**Findings and questions instead of a green light**

Non-lawyers, whether or not they have access to an attorney, are told to expect findings and a set of questions to raise before signing, rather than a verdict like "GREEN — sign it." Their outputs are framed as research for an attorney to review. No feature is withheld from them, so drafting, tracking, research and review all remain usable. Claude is instructed to explain this a single time and not on each output, under the cold-start-interview skill of the litigation-legal plugin in anthropics/claude-for-legal.